A developer's Claude Code plugin posts long incident summaries through a mocked MCP tool. His input check, `/.*INC-\d+.*resolved.*/`, accepts short summaries, yet a long one that appears to match aborts the run.

Value length can explain this. In Claude Code plugin evals (`claude plugin eval`), the `expect:` key of a mock file guards a tool's input, and each `/regex/` pattern there checks values only up to a maximum length. A longer value counts as a violation, and a violation aborts the run with score 0.

The limit depends on the pattern. Quantifiers can lower the maximum length, and a leading `^` raises it. His pattern is unanchored and has four quantifiers. The fix is to anchor with `^` and keep quantifiers few. Since his summaries begin with the incident ID, `/^INC-\d+/` checks the ID with an anchor and a single quantifier.